A team running a real-estate CRM wants its Claude assistant to keep notes on buyers across conversations, stored in the database that the product already uses. They would rather skip writing the plumbing that passes requests and results back and forth. Claude's memory tool runs client-side against storage the team controls, and four SDKs include helpers that take care of the tool interface and the tool-use loop.

The route depends on the language:

- **Python and C#:** subclass `BetaAbstractMemoryTool`.
- **TypeScript:** use `betaMemoryTool`.
- **Java:** implement `BetaMemoryToolHandler`.

Each helper lets the team back memory with storage of its choice, such as a database, files on disk, cloud storage or encrypted files. The helpers sit in each SDK's beta namespace, although the memory tool needs no beta header. If the CRM backend is Java, the team implements `BetaMemoryToolHandler` over its database.